The Projects page in Claude Enterprise Organization settings is where an organization turns the new version of projects on or off and chooses which roles can use it. For a custom role, the required permission is Owner access (Manage). Owner access is a beta permission that gives a custom role all the admin permissions of an Owner. Admins, along with custom roles that can manage members, see the Projects page in read-only form.